**Q: My service page is only about 200 words and I'm nervous that's too skimpy. What word count does Anthropic's small-business plugin say to aim for?**

It sets none. The content rewrite guide in the plugin's seo-ai-visibility skill says there is no target word count, and its instruction is to write until the question is answered, then stop. The guide separates thinness from shortness: thin pages fail because they do not answer anything, not because they are short. It also addresses your case directly, saying that padding a 200-word page to 1,200 words with filler makes it worse for both readers and machines. By that standard, the test for your page is whether it answers the customer's question.